The `terraform` block of the Enterprise Frontier Safeguards (EFS) S3 setup file for Claude Platform pins the tool versions:

```hcl
terraform {
  required_version = ">= 1.5.0"
  required_providers {
    aws = {
      source = "hashicorp/aws"

      # Test any provider version outside this range first.
      version = ">= 5.0, <= 6.75.0"
    }
  }
}
```

This means Terraform 1.5 or later and a 5.x or 6.x AWS provider, with testing needed before any version outside the range. Apply the file unchanged, using credentials for the AWS account that will own the bucket. Run it from a directory containing nothing else, keep a separate directory for each bucket, and read each plan before applying it.